Wanting Claude to browse freely for trend research, a cosmetics brand's developer considers three drafts: `*.com`, a star appended to the existing list of brand sites, and a star alone. He also adds `localhost` for testing.

Only the lone star is valid. In the Claude Tag API, a beta for Claude Enterprise organizations only, a Bundle's domain entries select hosts through `match.hosts`. The value `*` matches every host, and it can be used only in an allow entry that has no other host, so it can't appear in a block entry. The API refuses a wildcard over a top-level domain, like `*.com`, and a name without a dot, like `localhost`.

```json
{
  "match": {"hosts": ["*"]},
  "action": {"type": "allow"}
}
```

Read "Allow all hosts" in the Claude Tag documentation before adding this entry.